Four to eight words is the target length for the subject line of a sales outreach email, and those words should be specific, should make the reader curious, and should point straight at the hook, meaning the detail about the recipient that the message is built around. This rule comes from the formats guide of the compose-outreach skill, one of the skills in the partner-built Common Room plugin in Anthropic's knowledge-work-plugins GitHub repository.